**instrument-data-to-allotrope quick start**

The quick start of `instrument-data-to-allotrope`, a skill in Anthropic's bio-research plugin, begins by installing four Python packages:

```bash
pip install allotropy pandas openpyxl pdfplumber --break-system-packages
```

It then imports `Vendor` and `allotrope_from_file` from the allotropy library and converts an instrument file to the Allotrope Simple Model (ASM) by passing a file name and a vendor value:

```python
from allotropy.parser_factory import Vendor
from allotropy.to_allotrope import allotrope_from_file

asm = allotrope_from_file("instrument_data.csv", Vendor.BECKMAN_VI_CELL_BLU)
```